**Having the browser ready when a VS Code session opens**

Marcus tests web forms for an insurance software team and uses the Claude Code extension in VS Code. He often asks Claude to look at a page, then remembers that he has to type `@browser` first to connect his browser.

The **Enabled by default** setting of Claude Code's Chrome integration removes that step. Marcus types `/chrome` in the VS Code prompt box and turns on the **Enabled by default** switch. From then on, each VS Code session connects to his browser as it starts, so Claude can use the browser before he types `@browser`.

Connecting at start requires Claude Code v2.1.287 or later, and `claude --version` shows which version he has. The Claude in Chrome browser extension, version 1.0.36 or later, must also be installed. The CLI shares this setting, and leaving it on increases context usage.